**From a changed file to an open pull request**

Getting a code change in front of reviewers takes a Claude Managed Agents agent through three stages, each with its own mechanism. The change is first written to the repository's files, in the location where `github_repository` mounted them. Next the branch has to reach GitHub, and the agent pushes it from the shell using `bash`. Last comes the request for review itself, made by calling `create_pull_request` on the GitHub MCP server.